**Optional parameters in custom tools**

An optional parameter of a Claude Agent SDK custom tool is set up in two places: the input schema declares it optional, and the handler applies the default value. In TypeScript, add `.optional()` to the Zod field. In Python, the dict schema requires every key, so use the JSON Schema form, leave the parameter out of `required`, and read it with `args.get()`.

```typescript
import { tool } from "@anthropic-ai/claude-agent-sdk";
import { z } from "zod";

const greet = tool(
  "greet",
  "Greet a person",
  { name: z.string(), greeting: z.string().optional() },
  async (args) => ({
    content: [{ type: "text", text: `${args.greeting ?? "Hello"}, ${args.name}` }]
  })
);
```